**Case walkthrough: a reviewer picks up one flagged plugin**

An analyst at a Claude Enterprise organization opens the morning queue produced from the Plugins API. One organization-owned plugin is listed with `content_scan.assessment` of `warn`.

**Why is it here?** The baseline tests flag a `reach` of `remote` (for instance a declared MCP server or CLI), an assessment of `warn`, `fail` or `unknown`, and a `content_scan.status` of `errored`. The team keeps `warn` in the tests because it is ambiguous: it may be a plain warning or a failed scan that someone allowed in claude.ai, and the response does not say which. Dropping it would mean accepting every such allowance. The analyst recognizes an `errored` entry further down the queue. It has no `assessment`, and it returns nightly because its `null` `reason` stays as long as the compliance configuration that prevented the scan does.

**Is a download needed?** A version's files are fixed, so a version reviewed earlier is skipped unless its `content_scan` changed afterward. This one is new to the team, so the analyst fetches the archive with `GET /v1/organizations/plugins/{plugin_id}/versions/{served_version_id}/content`.

**What can be done during the review?** To take the plugin away from members, there is a permanent option and a reversible one. The reversible option is for organization-owned plugins, so it applies here.

**What if only this build is bad?** The release team can serve an earlier build with a key holding `write:plugins`:

```
POST /v1/organizations/plugins/{plugin_id}
{"served_version_id": "<the earlier version's ID>"}
```

The same request, carrying the new version's ID, promotes the corrected build later. Setting the served version pins the plugin, and a plugin cannot be unpinned.